**Revoking a Microsoft Graph permission from the Microsoft 365 connector**

Revocation in Claude for Government has three steps:

1. Clear the permission under **Access** on every **Microsoft 365** card that uses the application.
2. In the Entra admin center, remove it from the app registration's **API permissions**.
3. Revoke it under **Enterprise applications** > your application > **Permissions**.

A permission on the **User consent** tab, which members approved themselves, follows Microsoft's own steps. The change isn't immediate: Claude can keep using the permission until the member's current access token expires, up to about 28 hours later. Revoking the member's sessions can stop it sooner.